The /chronology skill in the litigation-legal plugin (Anthropic's anthropics/claude-for-legal repository) uses a breach notice as an illustrative example of an event that belongs in `chronology.md`, the advocacy-facing timeline of facts. In the example, the counterparty sent the notice on March 14. The entry is tagged 🟡, the skill's marker for relevant events, because it establishes the counterparty's knowledge. The same notice also goes in `history.md`, counsel's running log, if the intake referenced it.